**Q: My understanding is that the context window is the maximum input size, so I plan to set my app's input limit equal to it. Any problem with that?**

There is one: a Claude model's context window isn't for input alone. It is the most tokens the model can take in one request, and that total includes Claude's answer. An input limit equal to the context window leaves no space for the reply. Keep your app's limit below the context window, with room left for the answer. With Claude Opus 5.5, whose context window is 1 million tokens, your limit must sit under that figure. In the Claude API, compare your limit with the `input_tokens` value that `client.messages.count_tokens()` returns before you send the request.